Ngozi manages IT for a 40-person architecture firm that uses Claude on a Team plan. The partners asked her for a single copy of everyone's conversations plus the list of user records, and she had started asking colleagues to paste their chats into a shared folder.

Claude's organization data export does this in one step. It contains the conversation data and the user data for the whole organization. The limit is who can run it: organization exports are available only on Team and Enterprise plans, and only to the Primary Owner. If Ngozi holds the Owner role or is an ordinary member, she can't start it herself and has to ask the firm's Primary Owner. That person begins the export from Organization settings > Data and privacy, in the Claude web app or in Claude Desktop.